**List Bundle Credentials and Get Bundle Credential (Claude Tag)**

List Bundle Credentials and Get Bundle Credential are the endpoints of the Claude Tag beta organization API that read a Bundle's credentials. The list is ordered newest first by `created_at`, and the second endpoint returns one credential.

```
GET /v1/organizations/claude_tag/bundles/{bundle_id}/credentials
GET /v1/organizations/claude_tag/bundles/{bundle_id}/credentials/{credential_id}
```

Neither returns a secret. When a credential is added to a Bundle, its secret is not tried against the service, and no response returns it.